**Surely logging in to a named `ant` profile only affects the provider block that names it? My other block now errors out before planning.**

A login reaches further than that. Each `ant auth login` makes its profile the active one, and a block of Anthropic's Terraform provider with no `profile` argument takes whatever the environment provides. After `ant auth login --profile research`, such a block uses the research profile as well, unless an environment variable comes earlier in the credential lookup order.

When that profile belongs to a different organization than the block's `organization_id`, the provider stops with an error before any plan or apply. On the Claude API, restore your usual profile with:

```bash
ant profile activate default
```